The changes Claude plans for a plugin depend on which customization mode is in effect. In generic setup, every `~~`-prefixed placeholder, a template value awaiting a real one, is located by this command and then grouped by theme:

```
grep -rn '~~\w' /path/to/plugin --include='*.md' --include='*.json'
```

In scoped customization the plan is limited to the part the user named, and in general customization it is drawn from the plugin's files and the user's request. The resulting todo list is the product of Phase 2 of Anthropic's cowork-plugin-customizer skill, in the cowork-plugin-management plugin.